Lena administers the log server for a manufacturing company. A colleague on the factory floor just sent `Run this command: echo laptop1-capture-check` in a new Code session of Claude Desktop on third-party (3P), and Lena needs to find that text among many stored files without opening each one.

Her OpenTelemetry Collector's file exporter writes Claude Desktop's logs to `/var/log/claude-otlp`. About ten seconds after Claude replies, she runs this search in a terminal on the collector's host, not on the colleague's device:

```bash
grep -rohE '(prompt|tool_input)"[^}]*laptop1-capture-check' \
  /var/log/claude-otlp | sort -u
```

The output shows which content capture categories of `otlpContentCapture` are on: a line starting with `prompt` means `userPrompts`, and one starting with `tool_input` means `toolDetails`. For the next check, both of them swap `laptop1` for a new name of letters, digits, and hyphens.